**Claude Code versions for MCP skills**

Claude Code loads skills that a Model Context Protocol (MCP) server offers through the Skills extension, provided it runs in a supported setup. The minimum version depends on where the server came from:

* A connector added on claude.ai: Claude Code v2.1.347 or later
* Any other MCP server: Claude Code v2.1.331 or later

A skill here is a folder with a `SKILL.md` file that the server delivers.